Subtitle files cleaned up by a video-hosting tool look just as they did last month: same length, same format. Yet the output-token line on the Claude API bill grew after the developer moved the job to a different Claude model, and no prompt changed.

The likely cause is thinking, the reasoning a model does before its visible answer. The job used to run without it. On Claude models where thinking is always on, a workload that ran without thinking can bill more output tokens after migrating.

On such models, effort is the main control over thinking spend. The developer tries lower values of `output_config.effort` on a sample of subtitle files, keeping the requests otherwise identical, and checks that quality holds. Disabling `thinking` unchecked is risky, since some current Claude models answer a disabled or budgeted configuration with a 400 error.